To compare an attestation's old and new values on an Open Cybersecurity Schema Framework (OCSF) 1.6.0 event, look in two objects. The earlier value sits in `unmapped.previous_status` and the current one in `entity.data.status`, which is a person's statement and not a pass or fail result. The end date is in `entity.data.review_date`, and the security control is identified by `entity.uid`. These are verbatim copies of `previous_status`, `status`, `review_date` and `control` from an Anthropic Compliance API `org_security_control_attestation_updated` Security posture activity, present whenever the field is neither absent nor `null`.